Managed Agents, the Claude Platform beta feature whose agents can be built in the Claude Console, carries a HIPAA status of "Not eligible." That status holds for the feature as a whole and for every one of its sub-features. The applicable endpoints are `/v1/agents`, `/v1/sessions` and `/v1/environments`, so a workload that requires HIPAA eligibility should not rely on any of them.